An accounting team has packaged its month-end procedure for Claude, and Aisha is scripting in Rust how that package gets registered, looked up and eventually retired. She expects an edit call as well and cannot find one.

In the Anthropic Rust SDK, skills are managed in beta through `client.beta().skills()`, which has four methods. `create(SkillCreateParams)` sends `POST /v1/skills`, and `retrieve(SkillRetrieveParams)` sends `GET /v1/skills/{skill_id}`; both return `BetaSkill`. `list(SkillListParams)` sends `GET /v1/skills` and returns `Page<BetaSkill>`. `delete(SkillDeleteParams)` sends `DELETE /v1/skills/{skill_id}` and returns `BetaDeletedSkill`.

```rust
// params: SkillCreateParams
// returns BetaSkill
client.beta().skills().create(params).await
```

This client has no update method. A separate client, `client.beta().skills().versions()`, works with the versions of an existing skill and has a `create` method of its own.